Dynamic Client Registration (DCR) is not supported on Asana's V2 MCP server, according to the README of the Asana plugin for Claude Code. As a result there is no zero-config connect, and every user has to bring an Asana OAuth app of their own. When auth server or DCR errors appear, the fix is to supply a pre-registered client ID and secret through the `--client-id` and `--client-secret` flags:

```bash
claude mcp add --transport http \
  --client-id YOUR_CLIENT_ID --client-secret \
  --callback-port 8080 \
  asana https://mcp.asana.com/v2/mcp
```